A pottery studio's booking agent is already mid-conversation when the developer writes one patch to fix everything: rename the run, tag it with the kiln number, change which tools it may use and attach credentials that were forgotten at the start. The request comes back rejected.

The credentials are the cause. On Claude Managed Agents, `vault_ids` (references to MCP credentials) is create-only, and an update request that sets it is rejected. A session that needs those vault IDs must receive them at creation.

The other changes are allowed once `vault_ids` is removed from the request. A session update can override `title`, `metadata`, and the session-local `agent.tools` and `agent.mcp_servers`. The kiln number fits in `metadata`, which holds user-provided key-value pairs with a maximum of 8 keys. If the session was created with a `budget`, an update can only change or remove it.